An intern at a town planning office has a PDF traffic study on disk. She needs to pass it to Claude with Amazon Bedrock from a Python script, get answers that point back to pages, and she is unsure which keys describe the file.

The PDF goes in a `document` dictionary inside the user message. `"format"` is set to `"pdf"`, `"name"` labels the document, and `"source"` holds the file's raw bytes as `{"bytes": file_bytes}`. A fourth key, `"citations": {"enabled": True}`, switches on Claude's citations feature, which reports where in the document the information was found.

```python
with open("./study.pdf", "rb") as f:
    file_bytes = f.read()

document_part = {
    "document": {
        "format": "pdf",
        "name": "study",
        "source": {"bytes": file_bytes},
        "citations": {"enabled": True}
    }
}
```

She places `document_part` in the same message as a text part containing her question, such as `{"text": "Which roads were studied?"}`.